**Testing a telemetry destination from Python**

Running a test on an organization's telemetry destination is a POST, not a GET, sent to /v1/organizations/telemetry_destinations/{destination_id}/test. The reply has its own type in Anthropic's Python SDK, `BetaTelemetryDestinationTestResponse`, separate from the `BetaTelemetryDestination` type that represents the destination itself. No params beyond `destination_id` appear in the signature. On the SDK client `client`, the beta method that performs the test is `client.beta.organization.telemetry_destinations.test(destination_id)`.

```python
test_response = client.beta.organization.telemetry_destinations.test(destination_id)
```